A bulk update job at a staffing firm succeeds for most Claude add-ons but gets `403` on a résumé formatter that one recruiter built for herself. The developer suspects the key.

The cause is ownership. In the Plugins API for Claude Enterprise organizations, a plugin whose `owner.type` is `user` lives in one member's personal marketplace, a container of plugins. For such a plugin, uploading a version or choosing the served version (the one that members receive) returns `403`.

The API still allows three things: reading the plugin's details, downloading its files, and deleting it if its marketplace source is `manual`. The plugin's shares say who can use it, and `GET /v1/organizations/plugins/{plugin_id}/shares` reads them but cannot change them. Only the recruiter manages the shares and chooses the served version, and she does both in claude.ai. The job should skip uploads for member-owned plugins.